Amara runs an infrastructure team and has been copying pull request lists and chat threads into Claude Cowork one paste at a time so that it has material for her quarterly reviews. It takes most of an afternoon, and she misses things. She also wonders how much say she would have if Cowork reached into those systems itself.

Connectors replace the pasting. A connector lets Claude Cowork work directly with one of the user's systems, such as GitHub, Slack or Linear, and Cowork is more powerful when it can do so. To set one up, Amara navigates to **Customize → Connectors** in Cowork and connects each tool she wants it to draw on. The permissions and access stay under her control as the user.